A workspace can be left on the default card for Claude models that require 30-day data retention. In the Claude Console, that card reads **Anthropic managed**. Such a workspace is not on Enterprise Frontier Safeguards (EFS), the beta offering that writes encrypted data to storage you own. Its data goes instead to storage run by Anthropic, which is called Anthropic-managed storage.